**Q: If the `agentcore` CLI is broken, I assume the Makefile in the Long-Horizon Coding Agent demo is unusable too. Is that right?**

No, the Makefile is unaffected. LEARNINGS.md in anthropics/riv2025-long-horizon-coding-agent-demo reported that the `agentcore` CLI installed by `pip install bedrock-agentcore` failed with a `ModuleNotFoundError`, but it also notes that Makefile targets such as `make deploy-infra` and `make update-runtime-env` already use the AWS CLI. The breakage only touches ad-hoc commands that you type yourself.

For those, the workaround is to manage AgentCore runtimes directly through the AWS CLI:

```bash
aws bedrock-agentcore-control create-agent-runtime ...
aws bedrock-agentcore-control update-agent-runtime ...
aws bedrock-agentcore-control get-agent-runtime ...
```

The three subcommands create a runtime, update one and retrieve one. The `...` stands for the arguments of each command.